**Q: Before I spend an evening on the C# MCP client tutorial, what will I see when the finished thing runs?**

A run of the C# Model Context Protocol (MCP) client has four stages. It connects to the server that you named on the command line, for example with `dotnet run -- path/to/server.py`. Next it lists the server's available tools, printing `Connected to server with tools:` and a tool name for each. It then prints `MCP Client Started!` and opens an interactive chat session in the console, where you enter queries and get responses from Claude, using the `claude-haiku-5-5` model in the tutorial's code. Finally, it exits the session when you are done, which you signal by typing `exit`.